A seat cap limits how many members can count toward a grant for some programs in the Claude Console; not every program has one. When a grant from Anthropic goes over its seat limit, the assigned workspaces lose access until the organization is back under the limit. The fix is to reduce the number of members counted toward the grant and then check again.